`CLAUDE_CODE_DISABLE_NONESSENTIAL_TRAFFIC` is a variable that gained two effects in the Claude Code VS Code extension in version 2.1.336. While it is set, voice dictation is unavailable. Cloud sessions can also be refused once a chat has started. For cloud sessions in that situation, Anthropic's changelog says to open them on claude.ai/code.